Porting a per-tool override for Claude Managed Agents between Go and Java changes the wrapper, while the per-tool type keeps its name. For `web_fetch`, Go fills a union arm (`...` stands for your settings):

```go
BetaManagedAgentsAgentToolConfigParamsUnion{OfWebFetch: &anthropic.BetaManagedAgentsWebFetchToolConfigParams{...}}
```

The remaining built-in tools use `OfBash`, `OfRead`, `OfWrite`, `OfEdit`, `OfGlob`, `OfGrep` and `OfWebSearch`. Java creates the agent toolset's `configs` entry with a builder and hands it to `addConfig`:

```java
.addConfig(BetaManagedAgentsWebFetchToolConfigParams.builder()...build())
```